# Troubleshooting a move from Claude for Government Web to Claude Desktop

**Claude Desktop shows the regular claude.ai sign-in.** The device doesn't have the agency's managed settings yet. Claude for Government has no separate government app. It uses the ordinary Claude Desktop app, and settings deployed by the IT team connect that app to Claude for Government. Deploy them to the device.

**Single sign-on succeeds, but the user is told they haven't been added to an organization.** No routing rule covers that person. Accounts are created at first sign-in through a routing rule, or ahead of time through SCIM provisioning. Make sure a routing rule covers the user.

**An administrator can't find the admin portal in Claude Desktop.** The portal runs in the browser, at the agency's Claude for Government address followed by `/gateway`.

**The SIEM or log tool receives no new events and reports no error.** Check whether it still points at the web app's address. Compliance API keys from Claude for Government Web don't carry over, and a tool left on the old address misses new events, possibly without any error. Create a new key in the admin portal and switch the tool to the new address. Event types and request parameters differ from the web app's as well.

**Claude Desktop doesn't offer the Claude for Government Web import in a newly added organization.** The import, which copies a user's conversations and projects from the web app, isn't always enabled in an organization that an administrator adds. Ask your Anthropic representative to enable it, and hold off on moving in everyone else until then. Moving a single person in first and having them start an import reveals this early.